**Q: The conversation starters on the S&P Global sales tear sheet come straight out of the S&P data feed, don't they?**

They don't. In the Sales/BD template of the S&P Global plugin's tear-sheet skill, Conversation Starters is Claude's synthesis and not raw data from the tools. Claude composes these suggested questions from the data gathered in the earlier parts of the tear sheet, such as the prospect's strategic priorities. The template tells Claude to label the section clearly as synthesis. The plugin's README adds a general warning that generated outputs and data are not guaranteed to be correct and that LLM outputs should always be verified.